Kwame wants to save a review cycle. In one pull request he plans to switch a skill from its preview resource type to the regular one and also edit the skill itself.

The Anthropic Terraform provider's 0.4.0 notes (2026-12-18) advise splitting that work. When `anthropic_beta_skill`, `anthropic_beta_rbac_group` or `anthropic_beta_rbac_group_member` moves to the type without `beta_` through a `moved` block, the move should be applied before any other change. Until it is applied, a plan that changes or destroys the resource shows values that the configuration marks as sensitive.

So Kwame opens a first pull request with only the type change, the updated references, the removal of `betas` from the skill, and the `moved` block, which needs Terraform 1.8 or later. A resource holding such a sensitive value plans an update that changes nothing, so he expects that in the plan. His edit follows once the move is applied.